**Who frees the video delegate after raw Zoom capture**

When raw video capture finishes, an app built on the Zoom Windows Meeting SDK has no delegate to free by hand; it simply nulls two pointers. Deletion is handled by the SDK itself, and the capture guide in the Zoom plugin (anthropics/knowledge-work-plugins) warns against using `delete` on the object. The object in question is the renderer delegate, which receives the raw frames and is held in `videoDelegate`, alongside the helper pointer `videoHelper`.

```cpp
videoHelper = nullptr;
videoDelegate = nullptr;
```